`anthropic.claude-opus-5-5` is the model ID that a `count_tokens` (token counting) request uses on Amazon Bedrock, where the ID carries an `anthropic.` prefix. The Claude API and Claude Platform on AWS take the plain ID, `claude-opus-5-5`, in the same `model` field. A Bedrock request body for a token count looks like this:

```json
{"messages": [{"content": "Hello, world", "role": "user"}], "model": "anthropic.claude-opus-5-5"}
```